The test procedure for the Zoom Cobrowse SDK, as given in the get-started guide of the Zoom plugin (anthropics/knowledge-work-plugins), uses two browsers, or one incognito window plus one normal window. One opens the customer page, where the tester clicks "Start Support Session" and notes the 6-digit PIN displayed. The other opens the agent page, where that PIN is entered in the embedded iframe. The agent should then see the customer's browser, and both sides should show "Connected" status. Either side can click "End Session" to terminate.